For HTTP-based discovery of a Model Context Protocol (MCP) server, a document that can be read without auth, cached and indexed fits the transport well. One proposal provides exactly that in the form of a `.well-known/mcp.json` document. That proposal is SEP-2127, the MCP Server Card, and this characterization of it comes from SEP-2575 ("Make MCP Stateless", created 2025-06-18), which is preserved as a record of the accepted design. Binding requirements are found in the current MCP specification.